**Sample market sizing prompt for Claude Cowork?**

*Looking for something I can copy.*

This one names the market, lists the analysis, sets the formats and demands sources. TAM, SAM and SOM stand for total addressable, serviceable addressable and serviceable obtainable market.

```
I need a market sizing analysis for the enterprise project management software space in North America.

Include TAM/SAM/SOM calculations with your methodology, key market drivers and growth projections, competitive landscape overview, and investment implications.

Output as:

• Executive PowerPoint (10-12 slides)
• Excel workbook with detailed calculations
• Markdown source document with all citations

Source all claims.
```

Replace the market and region with your own, and paste it into a session of Cowork, the workspace in Claude. The last line tells Claude to back every claim with a source.